**Q: Porting our memory store calls to Claude Managed Agents for Amazon Bedrock. Same `agent-memory-2026-07-22` beta as on the Claude API?**

No, the Bedrock offering uses a different one. On Claude Managed Agents for Amazon Bedrock, the memory store endpoints take `managed-agents-2026-04-01` in place of `agent-memory-2026-07-22`. The Claude API works the other way around: there, `/v1/memory_stores` and its sub-resources require `agent-memory-2026-07-22`, which replaces the Managed Agents beta on those endpoints.

| Platform | Beta for memory store endpoints |
| --- | --- |
| Claude API | `agent-memory-2026-07-22` |
| Claude Managed Agents for Amazon Bedrock | `managed-agents-2026-04-01` |

If your code targets both platforms, select the beta name according to the platform being called.